Support contacts is a setting for Claude Enterprise organizations that determines which members are able to open tickets with Anthropic's human support team. An organization designates certain members as support contacts, and those members can reach a person at Anthropic. Users who have not been configured as support contacts are helped by AI support, which can answer many common questions instantly.